Noor, a student, is tidying her Claude Code setup. One plugin marketplace, a catalog she installed several plugins from, shows an error because its name imitates an official Anthropic one. She no longer wants it, and she assumes dropping the catalog leaves the installed plugins and their configuration alone. The command to drop it is:

```bash
claude plugin marketplace remove <name>
```

It does more than she expects. Besides removing the marketplace, Claude Code uninstalls its plugins and deletes their data, options, and secrets where it can. If a settings file declares the marketplace inline with `"source": "settings"`, removal deletes that entry too. That suits Noor if she is finished with the plugins. If she wants to keep a marketplace that isn't inline, she waits for its maintainer to rename it and runs `claude plugin marketplace update <name>`.